Settings for a marina's berth-reservation integration were typed by hand from a chat message, and now the installer rejects them. The developer needs something trustworthy to check the values against.

For an MCP tunnel in Claude Enterprise, that reference is the tunnel's page, which an Owner opens from **Organization settings > Tunnels** in claude.ai. Two setup errors are diagnosed there:

* **404 with `Tunnel not found`:** Compare your tunnel ID with the page. Correct yours if they differ. If they match, the setup token belongs to another tunnel, so run setup with a new token.
* **`Each tunnel has its own domain`:** Compare both the tunnel ID and the domain, and correct whichever is wrong. If both match, setup stored a wrong value, and that stored domain or ID is what has to be corrected.